**Q: I assumed every Claude model defaults to `high` effort, so I've been treating my Claude Opus 5.5 runs as high-effort runs. Is that right?**

That assumption is wrong for Claude Opus 5.5, whose default effort is `medium`. Effort is the setting that exchanges cost for intelligence, and its default depends on the model. Anthropic's notes on its internal agentic-coding benchmark give these defaults:

* Claude Opus 5.5: `medium`
* Claude Sonnet 5.5: `high`
* Claude Fable 5.1: `high`
* Claude Fable 5.2: `high` on the Messages API

A comparison of Claude Opus 5.5 and Claude Sonnet 5.5 "at their defaults" therefore sets `medium` against `high`. On that benchmark, Claude Opus 5.5 scored 86.6% at `medium` and 88.4% at `high`.